**Q: Post-compaction, the reasoning in my recent turns stopped verifying. What do I check?**

With on-demand compaction on the Claude API (beta `compact-2026-09-04`), thinking in the kept turns, meaning those that follow the summarized messages, verifies only when three things are all true:

1. The model serving this request can read that thinking.
2. Each compaction request sent since the thinking was produced ran on a model with preserved thinking (signed thinking blocks that are checked on replay).
3. `system` and `tools` are what the compaction request carried.

The third condition has a single exception: a tool marked `defer_loading: true` that nothing has referenced. The `compaction` block itself is still accepted on any model supporting the beta, with any `system` or `tools`, so acceptance doesn't rule out these causes.